Until last week, the token server behind a wine-subscription service's pairing agents accepted anonymous exchange requests. Now it turns away any caller that doesn't identify itself with a client secret, and the developer has that secret mounted as a file.

A self-hosted Claude Managed Agents server using `inference.credentials.supplier: oauth_exchange` can authenticate to the OAuth token endpoint with a client secret. Three settings work together:

- `inference.credentials.exchange.auth.type`: `client_secret_basic` or `client_secret_post`.
- `inference.credentials.exchange.auth.secret_file`: the path of the file that holds the secret, required with either type.
- `inference.credentials.exchange.client_id`: the server's OAuth client ID, required whenever `exchange.auth` is set.

```yaml
inference:
  credentials:
    exchange:
      token_url: "https://auth.example.com/token"
      grant_type: "urn:ietf:params:oauth:grant-type:jwt-bearer"
      client_id: pairing-agents
      auth:
        type: client_secret_post
        secret_file: /run/secrets/oauth-client-secret
```

`client_id` sits directly under `exchange`, not under `auth`. The secret stays in its own file, because credentials never go in the settings file.